Someone who subscribed to Claude Max, Ultra, or Team three days ago can't yet claim credit for the Claude Platform, because new subscribers become able to claim once they have been on an eligible plan for seven days. A subscription that is not active and in good standing doesn't qualify either. Both rules govern eligibility for the monthly API credits that these three plans include.